**Reading Claude's answer about channel access**

Suppose you post `@Claude what can you access from this channel?` in a new thread, and Claude's reply includes Gmail. That entry tells you the Claude Tag Gmail connector is live in that channel. Google Drive and Google Calendar signal the same thing in the same way: each one appears among the listed items after its Claude Tag Google connector goes live. Ask in a channel where the connector is on, because that is where the list is expected to include it.